# Reference card: token files and audiences for a Linked billing back end

Linked billing (Claude Platform OAuth, beta) lets an operator bill Claude API usage to a customer's Claude organization. The operator's back end presents JWTs from its own identity provider to two services, and each one checks the JWT's audience.

| | Federation JWT | Client assertion |
| --- | --- | --- |
| Purpose | Calling the Claude API as the operator service account | Authenticating the app to `auth.claude.com` |
| Audience required | The federation rule's audience; `https://api.anthropic.com` if the rule's audience is blank | Exactly one: the app's **Expected audience** |
| Where that value is set | The federation rule | The app's **Client authentication** tab |
| File named by | `ANTHROPIC_IDENTITY_TOKEN_FILE`, read by the SDK and CLI | `CLIENT_ASSERTION_FILE` |

When the rule's audience is blank, the two columns usually call for different values, and a single JWT won't satisfy both. Ask the identity provider for a separate JWT per audience and write each to its own file.

With the service account's federation settings in environment variables, the Python SDK client needs no arguments. This request is attributed to a customer's user profile but paid for by the operator, because it has no `billing_policy`:

```python
import anthropic

client = anthropic.Anthropic()

message = client.messages.create(
    model="claude-opus-5-6",
    max_tokens=1024,
    messages=[{"role": "user", "content": "Hello, Claude"}],
    user_profile_id="uprof_01HV9Z",
)
```

An explicit form of the same choice calls `client.beta.messages.create(...)` with these arguments plus `betas=["user-profiles-billing-2026-10-01"]` and `billing_policy={"type": "billing_policy", "bill_to": "self"}`. Both forms are refused for an organization that Anthropic has limited to billing customers.